**`resource` inside the `foundry` settings**

`resource` identifies the Microsoft Foundry resource that a self-hosted Claude Managed Agents server calls. Its value is the resource name, which is also the first part of the hostname `<resource>.services.ai.azure.com`.

```yaml
inference:
  provider: foundry
  foundry:
    resource: my-resource
```

The credential is absent from this block because it comes from the server's environment, as either a Foundry API key or Microsoft Entra ID.